A reporting analyst at a logistics firm has monthly summaries built as web pages and needs them turned into PDF files, and she also pulls figures from websites. When the claude-automation-recommender skill, from the Claude Code Setup plugin in anthropics/claude-plugins-official, meets work of this kind, it recommends Puppeteer MCP. This is an MCP (Model Context Protocol) server, a connection between Claude and an external tool, and the skill describes it as best for headless browser automation and web scraping.

Three situations call for it in the skill's reference: PDF generation from HTML, as in report generation; web scraping tasks, as in data extraction; and headless testing in CI environments. The analyst's monthly reports match the first situation, and her collection of figures from websites matches the second.